**Choosing a 5-series model for an app that calls its own functions**

Every family in the Claude 5 series offers at least one option. Haiku has a single one, `claude-haiku-5-5`. Fable has `claude-fable-5`, `claude-fable-5-1` and `claude-fable-5-2`, and Mythos mirrors that numbering with `claude-mythos-5`, `claude-mythos-5-1` and `claude-mythos-5-2`. Sonnet offers `claude-sonnet-5`, `claude-sonnet-5-5` and `claude-sonnet-5-6`, while Opus offers `claude-opus-5`, `claude-opus-5-5` and `claude-opus-5-6`. All of these models support tool definitions on Claude Platform.